**`tasks/result`, `tasks/list` and `notifications/tasks`**

`tasks/result`, `tasks/list`, and `notifications/tasks` aren't used by Claude Code. A Model Context Protocol (MCP) server that answers a tool call with a task can't rely on any of the three to deliver what happened. Claude Code learns the outcome by polling, so the server has to put the outcome in its `tasks/get` responses, for example `status` set to `completed` with the tool's output in the top-level `result` object.